**Ticketmaster plugin for Claude**

Ticketmaster is one of the plugins listed in the Claude marketplace on claude.com. Its listing carries the tagline "Search Ticketmaster For Events And View Tickets", which sums up the two things the plugin is for: looking up events and seeing tickets. The listing page, at claude.com/marketplace/plugins/ticketmaster, has an "Add to Claude" link that opens in a new tab, and a user follows it to add the plugin to Claude.